No charge for the app and no restriction to a particular plan: those were the access terms Anthropic gave when it brought Claude to Android on July 16, 2024. Someone on the Pro plan, someone on the Team plan, or someone on any other plan could use it, since Anthropic said it was accessible with all plans. These terms applied to the Claude Android app.